At a print shop, a Python order system traces its web traffic through one application-wide pipeline. The developer adding Claude-written proof notes wants those request records sent down a different pipeline that he built for the experiment, with the prompts included.

The Anthropic SDK normally sends its OpenTelemetry spans (trace records) to the tracer provider the application registered. A tracer provider is the object that creates spans and passes them to an exporter. The `tracer_provider` option selects another one. In Python it is a key in the `open_telemetry` dict, and content settings sit one level down, under `traces`:

```python
client = Anthropic(
    open_telemetry={"tracer_provider": provider, "traces": {"content_mode": "content"}}
)
```

Here `provider` is his experimental `TracerProvider`. Passing the dict overrides all `ANTHROPIC_OPEN_TELEMETRY*` environment variables for this client, and keys he omits use their defaults.